An astronomy club's volunteer coder runs a Python bot that remembers what each member observes. She has put off reducing its repeat-history costs because she expects to rewrite every string as a list of blocks.

Automatic caching in the Anthropic Python SDK avoids that rewrite. One keyword argument, `cache_control`, tells the Claude Messages API to cache the prompt through its last cacheable block, while `system` and each `content` remain plain strings:

```python
client = anthropic.Anthropic()

response = client.messages.create(
    model="claude-opus-5-6",
    max_tokens=1024,
    cache_control={"type": "ephemeral"},
    system="You are a helpful assistant that remembers our conversation.",
    messages=[
        {"role": "user", "content": "I observe with an 8-inch reflector."},
        {"role": "assistant", "content": "A good size for deep-sky objects."},
        {"role": "user", "content": "Which telescope did I mention?"},
    ],
)
print(response.usage.model_dump_json())
```

The last line prints the request's token usage. Minimum token thresholds for caching still apply. On Amazon Bedrock (`bedrock-runtime`), this top-level field produces a 400 error.